# Questions about same-named plugins in Claude Code

**Our repository ships a plugin in `.claude/skills/`. Why does one developer get different behavior?**
That developer may have a plugin with the same manifest name under `~/.claude/skills/`. Both locations hold what Claude Code calls skills-directory plugins, and between two of them the `~/.claude/skills/` copy loads. The project's copy is left out, with a row stating which path shadowed it.

**A plugin synced from claude.ai is reported as not loaded in my terminal. What happened?**
Some enabled plugin from a different origin uses the same name, and Claude Code loaded that one. Synced plugins rank last in a terminal session. Disable your own copy if you want the claude.ai version.

**What else can outrank a project's skills-directory plugin?**
Three origins can. For enabled plugins that share a manifest name across origins, a terminal session gives first place to a plugin whose id appears in managed settings `enabledPlugins`. Next comes an enabled plugin from `--plugin-dir`, `--plugin-url`, or `CLAUDE_CODE_PLUGIN_DIRS`, followed by an installed marketplace plugin. Skills-directory plugins are fourth, ahead of only the plugins synced from claude.ai.

**Can a local copy take the place of a required plugin in the Desktop app?**
Not through `--plugin-dir` or a skills directory. In the Claude Code Desktop app, a plugin your organization requires loads ahead of a plugin with the same name from either of those origins.